A developer setting up a code-review agent for an internal engineering team likes keeping everything in one place. His plan is to paste a key into the same configuration file as the log format and the listening address, so that a single file describes the whole deployment.

A self-hosted Claude Managed Agents server splits these two kinds of input. Settings come from one YAML file. Credentials come from the server's environment and never go in that file.

He has two ways to supply a credential. He can set it in an environment variable, which the server reads. Alternatively, the server can use the identity that his cloud attaches to the host it runs on. Ordinary settings such as the log format stay in the YAML file, and the key comes out of it.